Migration docs push Zoom Phone integrations toward call history/call element response shapes, yet Zoom's own sample CRM app had not followed them at the time of one review. The sample was still mapping its response through the legacy field `data.call_logs`. This mismatch was reported by the Zoom plugin for Claude, a partner-built plugin whose phone skill examined the CRM-Sample repository (https://github.com/zoom/CRM-Sample) in the reference file `crm-sample-validation.md`.